The Lindo AI extension is listed as a plugin in the Claude marketplace on claude.com. According to that listing, it lets users create three kinds of content using AI directly from Claude: websites, pages and blog posts. Lindo AI itself is a website builder platform for agencies, and the extension includes the tools create_website, create_page and create_blog among the ten it names.